**Pointing the Ruby MCP chatbot at a server**

To chat with Claude using the tools of an MCP (Model Context Protocol) server, launch the Ruby tutorial client and tell it where the server script is. Only the path changes with the language: `path/to/server.py` for Python, `path/to/build/index.js` for Node, or `path/to/server.rb` for Ruby. In each case the command in front of the path is `bundle exec ruby client.rb`.

```bash
bundle exec ruby client.rb path/to/build/index.js
```